`user_profile_id` is the only path parameter of the Claude API's Create Action URL endpoint, which creates a link to the Verification Portal for a profile's end customer. The parameter is a string. It holds the ID of the user profile that the action is for, and such an ID has the form `uprof_...`. Its place in the route is between `user_profiles` and `action_urls`:

```
POST /v1/user_profiles/{user_profile_id}/action_urls
```